**Requirements of the Anthropic SDK for Rust**

The Anthropic SDK for Rust (the `anthropic` crate, in public beta) has three requirements. The Rust version must be 1.94.1 or later. A C compiler is needed for the default TLS library, the component that handles encrypted connections. A tokio runtime, which runs asynchronous Rust code, is needed for the default HTTP client. The last two requirements are tied to the SDK's default components.